**Is it safe to paste a third-party API response into the chat as ordinary user text?**

*Our Claude API app calls a vendor's endpoint through a tool. It's structured data, so I assumed it was harmless.*

Treat it as untrusted. Anyone who can influence what that vendor returns might embed instructions that try to redirect Claude, an attack known as indirect prompt injection. Webpages, inbound email and user uploads carry the same risk. Deliver such content inside a `tool_result` block, the block that answers Claude's tool call, and keep it out of the `system` prompt and out of plain user `text` blocks:

```json
{
  "role": "user",
  "content": [
    {
      "type": "tool_result",
      "tool_use_id": "toolu_01A09q90qw90lq917835lq9",
      "content": "15 degrees"
    }
  ]
}
```

Anthropic's guidance on mitigating jailbreaks and prompt injections covers further hardening.